**Type `internal` on a workspace's storage fields**

`internal` is the type that detaches a customer-owned Amazon S3 bucket from a workspace under Enterprise Frontier Safeguards (EFS, in beta). In an Admin API workspace update, apply it to whichever fields name the bucket: `inference_data_privacy.safeguards_storage`, `inference_data_privacy.transcripts_storage`, or both. One request can carry the two changes. This Python value covers a bucket named in both fields:

```python
inference_data_privacy = {
    "safeguards_storage": {"type": "internal"},
    "transcripts_storage": {"type": "internal"},
}
```

Anthropic might refuse a detach that leaves Anthropic Human Review off.